The AI Fluency for Builders completion badge on Claude Academy lives in the account of the learner who earned it. From that account the learner can do two things with it: view the badge, and share a verifiable link to it. The badge gets there after the learner passes the course's final quiz with a score of 80% or higher.